**Q: I'd like my Helm release of the Claude Enterprise MCP tunnel to be called `prod-tools`, kept in the `mcp-tunnel` namespace. Any problem?**

Two. A custom install name must contain `mcp-tunnel`, as `prod-mcp-tunnel` does. It's also used everywhere for that install, including as the namespace.

The setup steps default to `mcp-tunnel`. Choose another name in these cases:

* You want a different release name, as you do here.
* A tunnel stack already runs in the `mcp-tunnel` namespace.
* With Argo CD, an Application or an earlier install's namespace already has that name, unless you're reusing your files after a compromise.

Leave any existing install as it is, since reusing its name can replace the running stack.